**How the instrument-data-to-allotrope skill chooses a parser**

The instrument-data-to-allotrope skill is part of the bio-research plugin in Anthropic's knowledge-work-plugins GitHub repository. It converts laboratory instrument files into the Allotrope Simple Model (ASM), a standardized format that the skill outputs as JSON. Its detection and parsing strategy has three tiers.

Tier 1 is native parsing with the allotropy Python library. The skill marks this tier as preferred and instructs Claude to always try it first. When a user provides a file, Claude is told to check whether allotropy supports it before falling back to manual parsing. The check has to be made against the library itself, because the auto-detection in the skill's main conversion script, `scripts/convert_to_asm.py`, covers only a subset of allotropy vendors.

Tier 2 is a flexible fallback parser, to be used only if allotropy doesn't support the instrument. It relies on three techniques: fuzzy matching of column names, extraction of units from headers, and extraction of metadata from the structure of the file. Its output is less complete than a native conversion. The ASM structure is simplified, full traceability is not included, and no `calculated-data-aggregate-document` is generated. That document is the part of an ASM file that holds derived values, kept apart from raw instrument readings.

Tier 3 is PDF extraction, and it applies to PDF-only files. Tables are extracted with pdfplumber, and Tier 2 parsing is then applied to them. Because Tier 3 ends in the Tier 2 parser, the fallback's limits on calculated data and traceability apply to a PDF-only file as well.